The review form at an interactive-fiction platform has a free-text box labeled "type of misuse", and staff describe problems in their own words. The platform serves Claude to publishers through Amazon Bedrock and holds the bucket where flagged transcripts arrive, so a developer must turn those notes into a formal answer.

Enterprise Frontier Safeguards (EFS) calls each flagged batch a Safety Case, and its response file reports a violation in a set way. The `determination` field is set to `violation`. The `policy_categories` field holds categories copied from the Case's own `policy_categories`, limited to those the reviewer confirmed and to four at most. When none of them fits, the category `other` is used:

```json
{
  "schema_version": 1,
  "case_id": "<id from the Case file>",
  "submitted_at": "2026-12-17T19:12:40Z",
  "determination": "violation",
  "policy_categories": ["other"],
  "verdicts": []
}
```

The free-text note can't become an extra field, because a response with other fields is dropped.